Three levels of visibility exist for case details in a `/claude-api build-eval` report on a Claude app. The cut that matters most, such as topic, heads a section of the eval table and is stored as `tags[0]`. Short labels such as language or user segment appear as chips in the eval and transcript views and occupy later `tags` entries. Provenance IDs and raw annotator notes are not needed for reading a result, so they travel unrendered in `meta`. All of these sit on the `results.jsonl` row with `prompt_id` and the full `prompt`.